Lucía has finished drafting a Claude Code configuration for the forty programmers at her online bookstore business. She is about to send it to everyone, but she has never seen it run and worries that a mistake would reach the whole team at once.

The README for the settings examples in the anthropics/claude-code repository recommends a step before that rollout: test configuration files locally, prior to deploying them to an organization. It names three files to which a draft can be applied for the test:

- `managed-settings.json`
- `settings.json`
- `settings.local.json`

Lucía can apply her draft to one of these on her own machine, run Claude Code, and see whether the restrictions behave as she expects. The check matters if she began from the repository's examples, since they are community-maintained snippets that may be unsupported or incorrect.